The wage-hour-qa skill in Anthropic's claude-for-legal employment-legal plugin ties the overtime (OT) multiplier to what was already paid. Citing 29 C.F.R. §778.110(b), it says an employee who received straight time for every hour, including OT hours, but no premium is owed only the half-time premium: `unpaid OT = 0.5 × regular rate × OT hours`. An employee who was not paid at all for the OT hours is owed 1.5× the regular rate on them. Claude must state which pay posture it assumes before computing, which the skill calls the most common error in the computation.